Customers of a recipe-costing app upload an ingredient price sheet and receive a cost breakdown. The developer's first draft tries to download every file tied to the run, without noticing that the customer's own price sheet is among them.

With Claude Managed Agents in TypeScript, a session's files are listed by passing the session ID as `scope_id`, together with the beta flag `managed-agents-2026-04-01`. The entries are in `files.data`. That list holds the files you mounted as well as what the agent produced, so entries whose `f.downloadable` is false have to be skipped before any download:

```typescript
const files = await client.beta.files.list({
  scope_id: session.id,
  betas: ["managed-agents-2026-04-01"],
});
for (const f of files.data) {
  if (!f.downloadable) continue; // the list also holds the files you mounted
  console.log(f.id);
}
```

In place of the `console.log`, the app then calls `client.beta.files.download(f.id)` for each entry that passes the check.